**Listing federation rules from a shell**

To fetch your organization's federation rules from a terminal, first get an `org:admin` OAuth access token, either with `ant auth login --scope org:admin` or from a workload identity federation rule. An Admin API key is no substitute. With the token stored in `$ANTHROPIC_API_KEY`, send it as a bearer credential alongside the version header:

```bash
curl https://api.anthropic.com/v1/organizations/federation_rules \
    -H 'anthropic-version: 2026-10-21' \
    -H "Authorization: Bearer $ANTHROPIC_API_KEY"
```

This request invokes the Claude API's beta List Federation Rules endpoint.